**Q: Clicked Import and got a screen asking where to import from. I have a zip from my old PC. Which option?**

Click **Choose file…** in the **From another computer** row, then pick your zip file.

That screen is called **Choose where to import from**. Claude Desktop's import dialog opens on it in Claude for Government organizations that also have the import from Claude for Government Web, the web app. The two imports bring different things. The web app import brings only what was in the web app, while the export zip file carries the Claude Desktop data from your old computer, so the zip file row is the one for a move between computers.